**Q: We're still on `claude-sonnet-4-6` and `claude-opus-4-6`. Must we jump to the newest models before trying the MCP connector?**

Both of yours are supported, so you can try it now. The MCP connector is the beta Messages API feature that connects Claude to remote Model Context Protocol servers.

Supported Opus models:
- `claude-opus-5-6`
- `claude-opus-5-5`
- `claude-opus-5`
- `claude-opus-4-8`
- `claude-opus-4-7`
- `claude-opus-4-6`
- `claude-opus-4-5-20251101`

Supported Sonnet models:
- `claude-sonnet-5-6`
- `claude-sonnet-5-5`
- `claude-sonnet-5`
- `claude-sonnet-4-6`

That makes seven Opus IDs and four Sonnet IDs. Copy them exactly, including the date suffix on `claude-opus-4-5-20251101`. Certain Haiku, Fable and Mythos models are supported too.